**Design note: tables for a local mirror of Compliance API groups**

A dashboard of Claude Enterprise groups can keep four tables, each filled by one Compliance API list endpoint.

*Groups.* Rows come from List Compliance Groups. Store `source_type` exactly as returned, since it records where the group originated. The value `scim` marks a group synced from an external identity provider through SCIM (System for Cross-domain Identity Management), and `direct` marks one created by hand through claude.ai.

*Roles.* A group's `roles` array contains only IDs, for example `rbac_role_01N2pQrS8tUvWxYz5AbCdEfGh`. Readable labels live in the List Compliance Roles records, which pair each `id` with a `name` and a `description`. Treat every entry in the array as a foreign key to the role table's `id` column.

*Members.* List Compliance Group Members supplies rows of this form:

```json
{
  "user_id": "user_01WxYzAbCdEfGhJkMnPqRsTu",
  "email": "priya@example.com",
  "created_at": "2025-06-01T10:00:00Z",
  "updated_at": "2025-06-15T14:30:00Z"
}
```

*Users.* A member's full name is obtained from the organization users list, so the dashboard joins `user_id` to that list's `id` and reads `full_name`. The `user_id` column should be indexed, because the same `user_...` identifier is accepted by the Activity Feed, the chat list and the remote session list.

*Loader.* One paging routine can fill all four tables. The role, group and group-member lists take the `limit` and `page` parameters that the organization users endpoint takes, and each replies with a `data` array, `has_more` and `next_page`. While `has_more` is `true`, the routine sends `next_page` back unchanged as `page`.